**Our cloud admin asks what Anthropic can actually see once we run the account-linking setup. What access does it grant?**

The setup shown in Anthropic's Verification Portal grants different access on each cloud:

- **AWS:** a role named `AnthropicVerification`. Its only permission is to read its own definition.
- **Google Cloud:** read-only access to the project's basic details and to its IAM policy.
- **Microsoft Azure:** the Reader role on the subscription. That role can view the subscription's resources and settings, along with some data such as logs.

You can remove this access at any time, and the account stays linked. For an AWS account or a Google Cloud project, you can't refresh the linked account until you grant the access again.